Three long jobs are under way when the owner of a podcast production studio learns that risk detection in Claude Managed Agents has flagged her show-notes agent. She wants everything halted at once, and she needs to know what that does to the work in progress.

The control for this is **Pause agent**, on the page with the agent's findings. A pause has three effects:

- Every session that the agent is running stops.
- New sessions are blocked.
- The sandboxes of all the agent's sessions end, whether those sessions were running or not.

The first two effects lift after she clicks **Resume** and confirms with **Resume agent**: new sessions can start, and a stopped session continues at its next message. The third effect is lasting, because resuming doesn't bring the sandboxes back.